**Q: A delete of our Bedrock Managed Agents resources halted, and everything is still in Terraform state. The message says it can't tell whether the resource exists. What should I look at?**

Look at two arguments in the provider block. With `platform = "bedrock"`, the Anthropic Terraform provider stops a run that reads or deletes a resource with `Cannot tell whether the resource exists` in either of these cases:

* Your AWS account doesn't have Claude Managed Agents in the region set in `aws_region`.
* The Amazon Bedrock project named in `workspace_id` doesn't exist.

In both cases the resource remains in state, which matches what you see. Check `aws_region` and `workspace_id`, correct whichever is wrong, and run the same command again. Use `terraform state rm` only if the resource is actually gone.